**Q: Zoom scopes for recordings, webinars and reports?**

The Zoom plugin's authentication-flows guide, in Anthropic's knowledge-work-plugins repository, includes five of them among the common Zoom OAuth scopes, which are the named permissions an app requests. Recordings have two: `recording:read` gives access to recordings and `recording:write` manages them. Webinars follow the same split, with `webinar:read` for reading webinar data and `webinar:write` for managing webinars. For reports the guide lists one scope, `report:read:admin`, which is used to view reports. An app that reads webinar data and views reports, for example, matches `webinar:read` and `report:read:admin`.